For teams that already run an orchestrator and specialist agents in production, Anthropic describes a target where the same model sees every raw tool result and decides each next step. The model issues tool calls in batches that the harness executes in parallel, then it calls more tools, asks the user something, or answers. It stops once it answers or hits a budget, and a goal or verifier check may run afterward. Turn budgets, cost budgets and write gates live in the harness. This one-model, one-context-window design is the single agent loop from Diane Sarkis's "Building agents: When to fold subagents into your main agent loop" (October 22, 2026).